**Design note: choosing a permission policy for a gateway's tools**

**Context.** An agent built with Claude Managed Agents on Amazon Bedrock (beta) needs MCP tools. On this platform, MCP servers are Amazon Bedrock AgentCore Gateways. The agent refers to a gateway by its Amazon Resource Name (ARN), where the Claude API uses a URL. The gateway keeps its tools' credentials and decides what the tools are called. A separate team maintains our gateway and adds tools to it over time.

**The default.** A permission policy controls whether a tool call needs approval. If the MCP toolset's `default_config` sets no policy, the toolset gets `auto`. Each call then has three possible results: it runs without our approval, it waits for our approval, or it is denied. Where `auto` isn't available, the toolset gets `always_ask` and each call waits. The agent toolset of built-in tools follows the same rule.

**Two consequences of `auto`.**

- The toolset's policy extends to tools that the gateway adds later. A tool published after the agent was defined can therefore run without anyone approving the call.
- Claude Managed Agents can send extra model requests to evaluate a tool call. The Charges section of AWS's guide to Claude Managed Agents explains how AWS bills them.

**Decision.** We want a person to approve every call, including calls to tools we haven't seen yet. The request that creates the agent sets the MCP toolset's `default_config.permission_policy` to this value:

```json
{"type": "always_ask"}
```

The same value goes on each `configs` entry that names another policy, because an entry's policy overrides its toolset's. In exchange, our client must answer a confirmation request for every gateway call.